"It can create dashboards and charts for me, then push them up onto our dashboard system so I can share them with everyone else," said marketer Olivia Johnston about the agent she used with Claude at Warp. Querying internal data that way took her minutes rather than a wait in the data team's queue. Anthropic's case study described a wider, unanticipated group like her: analysts and marketers reaching internal CLIs and data tools through Warp's terminal while an agent covers what is unfamiliar.